`listed.Data` holds the entries that `client.Beta.Sessions.Resources.List` returns in the Anthropic Go SDK, one for each resource attached to a Claude Managed Agents (beta) session. Ranging over it gives access to `entry.ID` and `entry.Type`. The call itself takes a context, the session ID and an empty `anthropic.BetaSessionResourceListParams{}`.

```go
listed, err := client.Beta.Sessions.Resources.List(ctx, session.ID, anthropic.BetaSessionResourceListParams{})
if err != nil {
    panic(err)
}
for _, entry := range listed.Data {
    fmt.Println(entry.ID, entry.Type)
}
```